**Q: My customer asked which inbox they should watch for Safety Case notices. What address or channel do I give them?**

There is no notice to wait for. When a customer holds their own Amazon S3 or Google Cloud Storage bucket under Enterprise Frontier Safeguards (EFS) on Claude Platform, Anthropic doesn't notify them of a Safety Case. They learn about one by setting up alerts for new files in their bucket, so tell them to put those alerts in place. Timing matters because a Safety Case has a 7-day response period, and the customer has to answer it with a response file. You can't respond on their behalf.